IT operations is one of three groups of IT general controls (ITGCs) in the audit-support skill of Anthropic's finance plugin. The group covers batch job monitoring and exception handling; backup and recovery procedures, meaning regular backups and tested restores; system availability and performance monitoring; incident management and escalation procedures; and disaster recovery planning and testing.